**Q: If I mangle a value in Claude Desktop's managed configuration, the app just ignores it, right?**

It used to. Claude Desktop v1.40609.0 (2026-08-27), in a change listed for third-party (3P) deployments, made an unreadable value engage its restriction instead:

- Keys such as `disabledBuiltinTools`, `builtinToolPolicy`, `coworkTabEnabled` and `disableBundledSkills` fall back to their restrictive value.
- An unreadable `managedMcpServers` keeps Code sessions restricted to managed MCP servers.
- An unreadable `isDesktopExtensionEnabled` disables extensions, and an unreadable `isDesktopExtensionSignatureRequired` requires signed ones.
- An unrecognized tool-permission value is applied as the most restrictive setting, `ask` for a built-in tool and `blocked` for a plugin-delivered tool, and is reported as a configuration error.